If a Claude Enterprise organization tags individual chats and sessions as well as projects, a cost total limited to projects leaves the chat and session spend out. Grouping with `tags.claude_project[cost_code]` gives that project-only figure. To include projects, chats, and sessions together, the beta Analytics API cost report takes this grouping instead:

```
group_by[]=tags.claude_apps[cost_code]
```

Since tag filter text is part of the URL, request logs may record it.